While reading through frame-conversion code for a Windows video app, a graphics programmer sees that the distance from one row of picture data to the next is worked out with a shortcut. She wonders whether the library can simply report the true value.

It can, according to the Zoom plugin's Windows Video SDK guide in Anthropic's knowledge-work-plugins repository. That row-to-row distance is the stride. The guide's production quality review flags a simplified stride calculation in the Zoom Video SDK C++/CLI wrapper, ZoomVideoSDK.Wrapper, at lines 1162 and 1212, and rates it low severity. Its recommendation is to read the real strides of the YUV frame from the frame data, one each for Y, U and V, using `data->GetYStride()`, `GetUStride()` and `GetVStride()` in place of the simplified calculation.